**I've worked with the `key` action in the Claude Messages API's `computer` toolset. My understanding is that keeping a key pressed for a while is a separate action that writes key names the same way. Correct?**

Yes. The separate action is `hold_key`, represented by `ComputerHoldKeyToolUseBlock` with an input of type `ComputerHoldKeyInput`. It holds down a key or key combination for a specified duration, whereas `key` presses a key or combination. Because `hold_key` uses the same key syntax as `key`, modifiers are joined to a key with "+", as in "ctrl+s", and names such as "Down" or "Page_Down" are written the same way in both. An input that holds the Down key for 2 seconds looks like this:

```json
{ "text": "Down", "duration": 2 }
```